Full control over a tool's interface comes from writing a custom tool definition with an explicit input schema, and developers building their own browser automation tool for Claude can start from a complete example. That example is the pair of constants `BROWSER_TOOL_DESCRIPTION` and `BROWSER_TOOL_INPUT_SCHEMA` in `browser.py` of the Browser Automation Demo (claude-quickstarts, `browser-use-demo`). They supply two of the three fields that `to_params` returns:

```python
{
    "name": "browser",
    "description": BROWSER_TOOL_DESCRIPTION,
    "input_schema": BROWSER_TOOL_INPUT_SCHEMA,
}
```

The tool itself is created with `browser_tool = BrowserTool()`.